**Q: I remember the resumption setting in Claude's beta Messages API being simply on or off, with no third mode. Am I remembering that correctly?**

You are. `BetaResumptionParam` is a union of exactly two types, `BetaResumptionEnabled` and `BetaResumptionDisabled`, so the parameter takes either the enabled form or the disabled form. It is easy to confuse with a similarly named type, `BetaStopDetailsResumption`, whose two variants are `BetaResumptionAvailable` (the stop has a token) and `BetaResumptionUnavailable` (the stop has no token). The words differ: enabled and disabled belong to `BetaResumptionParam`, while available and unavailable belong to the stop details type.